Kwame has just cloned Anthropic's claude-cookbooks repository for a workshop he is teaching, and he needs to package the research agent so it can run in a container. He found a Dockerfile under `hosting/` but is unsure which folder to stand in when he builds.

The Tier 1 Local Docker instructions build the image from the `claude_agent_sdk/` directory, one level above `hosting/`:

```bash
cd claude_agent_sdk/
docker build -f hosting/Dockerfile -t research-agent .
```

The `-f hosting/Dockerfile` flag points to the Dockerfile, since it is not in the current directory. The `-t research-agent` flag names the image, and the trailing dot makes `claude_agent_sdk/` the build context. Once the build finishes, Kwame can refer to the image as `research-agent` in the `docker run` command for ephemeral mode, which answers one prompt and exits.